The Tone-by-Context Matrix of the Brand Voice plugin assigns each content type a formality, energy and technical depth level plus a key principle. Cold outreach is set at Medium formality, High energy and Low technical depth, under the principle "Hook fast, earn attention". An enterprise proposal is set at High formality, Medium energy and High technical depth, under the principle "ROI and precision".